`chatAdvancedFileAnalysisEnabled` was a setting for third-party (3P) deployments of Claude Desktop until v19.56994.1 (2026-12-22) removed it, a change marked as breaking. The setting `desktopHome` replaced it. The removed key had already lost its effect on many installations: versions from 4.16336.0 on have ignored it since December 17, 2026.